Listing an agent's versions on the Claude API yields more than version numbers. In the example response for the beta Managed Agents call `GET /v1/agents/{agent_id}/versions`, an entry includes `model`, `system`, `tools`, `skills`, `mcp_servers`, `multiagent` and `execution_identity`, along with `id`, `name`, `description` and `metadata`, plus `created_at`, `updated_at` and `archived_at`. The integer `version` is 1 in that entry, and `type` is `"agent"`. Such complete agent objects make up the `data` array of List Agent Versions.